The QuickDesign skill (anthropics/claude-plugins-community) says neither of its two avatar-plus-product video paths is universally right. Banana pre-stage, which renders the composition as one Nano Banana image before Seedance reference-to-video (R2V), is the safer default for first-time UGC (user-generated-content style) work with a new avatar and a new product. Direct multi-ref R2V, which passes avatar and product as separate references, is fine for repeat work where the avatar's identity is known to render cleanly. Claude states the chosen path in the plan summary.